**Where do you see what an Asana agent is for and what it can touch? Can its reach be limited to a few projects?**

Each Asana AI agent has a profile page, according to Anthropic's September 2026 article on Asana. The page lists the agent's name and purpose, the people who can use it, its administrators, instructions, skills, integrations, and permissions. Access can be kept narrow. Arnab Bose, Asana's Chief Product Officer, put it this way: "Asana is a contained work surface." He explained that you could grant access to a specific set of projects rather than everything, to a specific set of documents, or to a combination of documents and apps.